# Troubleshooting List Models (`GET /v1/models`) on the Claude API

These entries cover the beta List Models method, which returns the models available for use in the Claude API.

**The call fails with HTTP 400.** Open the response body and read `error.details.error_code`. Two codes are listed for this method, `claude_code_key_creator_not_member` and `organization_on_hold`, and each arrives with status 400. Since they share a status, the status alone cannot tell them apart; log the code. List Models can also return the general HTTP errors that any method may return, so a failure need not carry either code.

**An expected model is absent from the results.** You may be looking at a single page. The `limit` parameter defaults to `20` items and accepts values from `1` to `1000`. Check the boolean `has_more`: when it is `true`, further results lie in the direction you requested. Take `last_id`, the ID of the last entry in the `data` array, and send it as `after_id` to get the next page:

```bash
curl "https://api.anthropic.com/v1/models?after_id=$LAST_ID" \
    -H 'anthropic-version: 2026-10-21' \
    -H "Authorization: Bearer $ANTHROPIC_API_KEY"
```

`last_id` may be null, so confirm it has a value first. If paging does not reveal the model, it may be retired, because retired models are listed only when `retired` is given in the `lifecycle[]` filter.

**A model is still listed although its `retires_at` date has passed.** This is consistent behavior. `retires_at` is a scheduled retirement date, and on a model whose `lifecycle` is `deprecated`, a date in the past shows that retirement is running late. Only a `lifecycle` value of `retired` means that the model has been retired.